**Design note: how identity is handled when December 2025 Anthropic Interviewer responses are studied**

Anthropic Interviewer is a research survey tool, and Anthropic uses the responses that it gathered. For sessions completed in December 2025, the responses go toward conducting research, improving Anthropic's models and services, and publishing results, all in accordance with how Anthropic uses Feedback data. Two rules govern the link between those responses and the person who gave them, and each rule has its own trigger.

*Direct review.* The first rule applies if Anthropic's product and research teams review a participant's responses directly. In that case the responses are de-identified from the participant's user ID during the review. An email address is an example of a user ID.

*Analysis together with account information.* The second rule applies if Anthropic analyzes responses in conjunction with identifiable account information. That analysis is done in an anonymized manner. Aggregation is one example of how this is done, and a similar privacy-preserving technique may be used instead.

The two cases are easy to confuse, so it helps to ask what the activity is. Product and research teams looking at the responses themselves calls for de-identification from the user ID. Studying responses alongside identifiable account information calls for anonymized analysis.

Both rules are conditional. They do not say that every December 2025 response is reviewed directly or analyzed with account information; they state how the data is treated if either activity takes place.